**Spreading a large migration across agents in Claude Code**

Converting a `src/` directory from JavaScript to TypeScript is the kind of migration that Claude Code can divide among dozens, hundreds or even more worktree agents. Every agent stays isolated, runs tests on its own changes and opens its own PR. Before distributing anything, Claude Code interviews the user about the migration. The command behind this workflow is `/batch`:

```
> /batch migrate src/ from JavaScript to TypeScript
```